A concert-discovery app lets Claude use web search to find upcoming shows. Occasionally a reply stops before the list is done, and the developer's workaround is to throw the reply away and ask the original question again.

Those replies deserve a look at `stop_reason`, the field that says why a response ended. When a Claude API request uses server tools such as web search, the API might return the value `pause_turn`. The response is paused, and the conversation can be continued.

To resume, the app makes a follow-up request and passes the paused response back as-is. It should not trim, reword or rebuild the response first. Adding a `pause_turn` branch to the code that inspects `stop_reason` replaces the workaround: on that value, the app sends the unmodified response back and does not present it to the user as the finished list.